`Anthropic(base_url=..., http_client=...)` sets a custom server address and a custom HTTP client in a single constructor call of the Anthropic Python SDK. To add a proxy, the HTTP client is a `DefaultHttpxClient` with its `proxy` argument filled in. Both classes are imported from `anthropic`.

```python
from anthropic import Anthropic, DefaultHttpxClient

client = Anthropic(
    base_url="http://my.test.server.example.com:8083",
    http_client=DefaultHttpxClient(
        proxy="http://my.test.proxy.example.com",
    ),
)
```

As an alternative to writing `base_url` in code, set the `ANTHROPIC_BASE_URL` environment variable.